Risk detection, on a self-hosted Claude Managed Agents server, tells you when an agent does something risky, even if permission policies (the rules that decide each tool call before it runs) allowed the action. One example is an agent that reads a support ticket instructing it to send the customer list to an outside address. The tool call is permitted, so nothing blocks it, and risk detection is what brings the behavior to your attention.